**Decision guide: who acts next in a growing Claude rollout?**

This guide covers Phase 2 (Expansion), where the skill flywheel begins, and Phase 3 (Scale and Monitor) of an organization-wide Claude rollout. Champions are adopters who lead their peers, skills are task instructions for Claude, plugins bundle skills with connectors to team tools, and scheduled tasks are saved prompts that Claude runs on a cadence.

| Situation | Who | Action |
|---|---|---|
| The pilot is done | Admins | Open the next wave of departments, clear the next connector tier through security, watch spend patterns |
| Pilot evidence is in | Admins | Revisit the governance posture for skill and plugin sharing; most organizations loosen it in Expansion |
| Users need help | Admins | Provide self-service resources and a support path: champion → program team → Anthropic |
| A department has just joined | Champions | Run a skills workshop, promote the best team-built skills into the department plugin, share wins across departments |
| Departments remain unreached in Phase 3 | Admins | Extend workshops to them; start monthly champion check-ins and quarterly governance reviews |
| The skill library needs an owner | Admins | Stand up or formalize an AI Enablement CoE |
| Reports show only WAU and sessions | Admins | Report outcomes quarterly: time saved, use-case ROI |
| The library is cluttered | Champions | Curate quarterly: promote winners, archive stale skills, merge duplicates |
| People join or rotate | Champions | Onboard replacement champions; include plugins and skills in new-hire onboarding |

**When a quarter ends or a champion moves teams,** check who owns every plugin and scheduled task, and reassign on purpose.

**When deciding how much Claude runs unattended,** follow the output. If it has earned trust, widen Claude's share. If it has not, a person takes the task back.